To catch mistakes before requests leave the server, the author of a radio-playlist planner is writing a validation schema for Claude's reasoning settings. The first draft allows every option in every combination.

In the Messages API, the fields permitted inside `thinking` depend on its `type`, so the schema needs one branch per type:

| `type` | Fields beside it |
| --- | --- |
| `"adaptive"` | `display`, `block_binding` |
| `"enabled"` (deprecated) | `budget_tokens` (required), `display`, `block_binding` |
| `"disabled"` | None |
| `"between_tools"` | None |

`display` chooses which text the thinking blocks hold, and `budget_tokens` is the token budget that Claude thinks against. `block_binding` belongs to preserved thinking, and a request that uses it needs the `thinking-binding-controls-2026-08-01` beta, so the schema should check for that too. A valid adaptive value looks like this:

```json
{"type": "adaptive", "display": "summarized"}
```